**Router across Haiku, Sonnet and Opus: will the pre-send count work for each one?**

*Direct Claude API. I pick a model by prompt size. Any model I need to special-case?*

No special cases are needed. On the Claude API, token counting is available for the Messages API with all models, meaning every active model, so Claude Haiku 5.5, Claude Sonnet 5.6 and Claude Opus 5.6 are all covered. Token counting returns an estimate of a message's input tokens before you send it, through `/v1/messages/count_tokens`.

For a router, remember that the endpoint counts under the tokenizer of the `model` you pass, so count with the ID of the model you plan to use. The all-models coverage does not extend to Amazon Bedrock (bedrock-runtime), which supports a shorter list.